Shelf cards in a wine shop's app have limited room: a short description, some bulleted pairings and one brief serving tip. The developer sends Claude an XML skeleton with empty tags, and keeps a separate list of length rules further down the prompt that drifts out of sync whenever a tag changes.

Those rules can live inside the tags. When Claude receives an example format as an XML template, each tag's placeholder text can describe what belongs there, including length and style. Anthropic's market-intelligence example uses `<overview>A 50-word summary.</overview>`, `<strengths>- Bullet points</strengths>` and `<strategy>A 30-word strategic response.</strategy>`. For wine:

```text
<wine>
  <name>Wine name</name>
  <description>A 35-word description.</description>
  <pairings>- Bullet points</pairings>
  <tip>A 15-word serving tip.</tip>
</wine>
```

Each field now carries its own instruction, right where Claude fills it in.